**Q: When did Clay ship Claude, and did usage fall off after the launch buzz?**

Clay added Claude to its sales outreach platform in April, according to Anthropic's case study on the company, which gives the month without a year. Usage did not fall off in the period the case study covers. It reports that adoption among Clay users started high and had steadily increased since the addition. Clay lets users pick their preferred model, and within weeks of the April launch Claude 3 Haiku had become a top choice among customers for identifying leads, enriching data and generating personalized sales messaging.